**Finding out which tool failed, and why, in a Claude Code hook**

To report a failure, a hook needs the tool, its arguments and the problem. Claude Code supplies the first two as `tool_name` and `tool_input`, just as it does for `PostToolUse`, and puts the problem in a top-level `error` string. For a Bash call to `npm test` with a missing module, that could be:

```json
"error": "Exit code 1\nError: Cannot find module 'express'"
```

Two optional fields, `is_interrupt` and `duration_ms`, may accompany it, and MCP tools add an `mcp_server` object. Together these fields are delivered to hooks on the `PostToolUseFailure` event.